Marta builds an internal tool in Python where site reliability staff hand Claude a long investigation. Her users keep asking for a Stop button, because they sometimes notice halfway through that they described the wrong service. Her prototype uses `query()` from the Python Agent SDK, along with a few hooks and custom tools.

Stopping work partway is an interrupt, and in the Python Agent SDK interrupts are supported only by the `ClaudeSDKClient` class. The `query()` function does not support them, so the Stop button means moving to `ClaudeSDKClient`.

The switch costs her none of the features she relies on. Streaming input, hooks, and custom tools are supported by both `query()` and `ClaudeSDKClient`. Needing one of those three is therefore no reason to pick either option, while needing interrupts settles the choice in favor of `ClaudeSDKClient`.